An analyst wants a summary of an annual report and, separately, a list of insights from it. Both jobs fit in one submission to Claude. The PDF is read and base64-encoded once, and each job becomes its own request that includes the identical document block, a different prompt and a distinct `custom_id`. The Python code below sends the pair in one call to the Message Batches API.

```python
import anthropic
import base64

with open("document.pdf", "rb") as f:
    pdf_data = base64.standard_b64encode(f.read()).decode("utf-8")


def make_request(custom_id, prompt):
    return {
        "custom_id": custom_id,
        "params": {
            "model": "claude-opus-5-6",
            "max_tokens": 1024,
            "messages": [
                {
                    "role": "user",
                    "content": [
                        {
                            "type": "document",
                            "source": {
                                "type": "base64",
                                "media_type": "application/pdf",
                                "data": pdf_data,
                            },
                        },
                        {"type": "text", "text": prompt},
                    ],
                }
            ],
        },
    }


client = anthropic.Anthropic()
message_batch = client.messages.batches.create(
    requests=[
        make_request("my-first-request", "Summarize this annual report."),
        make_request("my-second-request", "Extract 5 key insights from this document."),
    ]
)
```